**Q: Several MCP servers failed to connect in Claude Code. Any way to retry the whole lot?**

Run this in Claude Code's interactive terminal:

```
/mcp reconnect all
```

The command was added in Claude Code 2.1.284 on September 28, 2026. It retries, all at once, two groups of MCP (Model Context Protocol) servers: those that failed to connect and those that need authentication. If three servers failed to connect and a fourth needs authentication, one `/mcp reconnect all` retries all four together. The release added it for the interactive terminal, so that is where to type it. You can confirm that your installation includes it with `claude --version`.